**Keep cookies and Clear browsing data in the Browser pane**

**Keep cookies** and **Clear browsing data** are two items in the **⋯** menu of the Browser pane, the built-in browser in Claude Desktop's Code tab. **Keep cookies** decides whether the Browser holds on to cookies after Desktop is quit. It makes no difference in an SSH session, where cookies are lost under either choice. **Clear browsing data** removes the data the Browser has saved.